The Helm stop sequence for a Claude Enterprise MCP tunnel stack scales the deployment to zero, waits up to 330 seconds for the gateway pods to be deleted, and then uninstalls the release.

```bash
kubectl -n mcp-tunnel scale deployment/mcp-tunnel --replicas=0
kubectl -n mcp-tunnel wait --for=delete pod --timeout=330s \
  -l app.kubernetes.io/instance=mcp-tunnel,app.kubernetes.io/component=gateway &&
  helm uninstall mcp-tunnel -n mcp-tunnel
```

Should the wait time out, look for a stuck pod with `kubectl -n mcp-tunnel get pods` before running the commands a second time. These commands assume the install name `mcp-tunnel`, and Argo CD or `kubectl apply` installs omit the uninstall.